Claude Haiku 5.5 is the sole member of the Haiku family that supports the browser and computer use SDK toolsets, the Python and TypeScript classes that pass Claude's browser and desktop calls to a developer-supplied driver. Support is in beta and goes through the Messages API. The model appears on each platform that has the toolsets: the Claude API, Amazon Bedrock, Claude Platform on AWS, both Claude Models on Google Cloud offerings and both hostings of Microsoft Foundry.